Farah's tutoring agent fails whenever Claude tries to rename a notes file. Her Python backend reads `tool_input["path"]` for every operation, and for a rename that key is not the one she should be reading.

The commands of the Claude API memory tool, `memory_20250818`, each have their own input fields alongside `command`, and the client-side handler must read the right ones:

| Command | Input fields |
|---|---|
| `view` | `path` |
| `create` | `path`, `file_text` |
| `str_replace` | `path`, `old_str`, `new_str` |
| `insert` | `path`, `insert_line`, `insert_text` |
| `delete` | `path` |
| `rename` | `old_path`, `new_path` |

Renaming is the one command that uses a pair of paths, so her branch should look like this:

```python
if cmd == "rename":
    return self._rename(tool_input["old_path"], tool_input["new_path"])
```

Her `_rename` method then moves the file from the old location to the new one and returns a string.